Sometimes the enforcement actions of a user profile are momentarily unreadable. When that happens during a status-filtered listing on the Claude API, the request fails, and the error type is `overloaded_error`. This applies to calls to the beta endpoint `GET /v1/user_profiles` that include `enforcement_status[]`, the parameter that keeps only profiles whose status is among the chosen values `unrestricted`, `pending`, `restricted` and `banned`.